A team running an opaque agentic system has no way to tell whether its agents are producing the intended results or working toward an attacker's goals after a compromise. Closing that gap takes more than a record of agent actions, since the reasons behind them must be understood and the information must arrive in time to act. Anthropic's guide "Zero Trust for AI Agents" makes this case for visibility in Phase 8 of its agent implementation workflow, titled "Measure what matters."